**Request shape for `/model/{model-id}/invoke` on Amazon Bedrock**

The `/model/{model-id}/invoke` path of Amazon Bedrock's `bedrock-runtime` endpoint takes the Claude model ID in the URL itself. For Claude Opus 5.6, the path is `/model/global.anthropic.claude-opus-5-6/invoke`, using the prefixed inference profile ID. The JSON body of a basic cURL request then carries three fields: `anthropic_version`, `max_tokens` and `messages`. A minimal body that sends one user message looks like this:

```json
{
  "anthropic_version": "bedrock-2023-05-31",
  "max_tokens": 1024,
  "messages": [{"role": "user", "content": "Hello, world"}]
}
```